**What follows the model rather than the Claude Code provider**

Several Claude Code features, such as fast mode and web search, vary with the provider used for authentication. Other abilities belong to the Claude model itself, so they function wherever that model is offered, whether on a Claude subscription or through a cloud provider. Extended thinking, PDF input, and vision fall into this second group, known as model capabilities.